**What's the training opt-out called in Claude? I can't find anything by that name.**

Look for "Help Improve Claude". On consumer accounts such as Claude Free, Pro and Max, that toggle controls whether Anthropic uses your chats and coding sessions for model training. To reach it, open Settings and then Privacy, either on a computer or on a mobile device. Clicking the button under the "Help Improve Claude" label switches it off or on.

Be aware that the off position has an exception: conversations that Anthropic's safety classifiers flag may still be used for trust and safety purposes. Data that is part of training already under way, or of models already trained, also remains there.